Several gaps in an alternative-investments brief call for the advisor's answer. Claude may have assumed a cash buffer, defaulted to a trailing 12-month window, or failed to match two positions that might be one fund. The firm may or may not count unfunded commitment toward its target. A platform may have returned `NOT CONNECTED` while another for the same step answered, in which case an upload or paste adds any holdings there. Cells marked "— pending [source]" or "not available" may need input. Anthropic's Claude for Financial Advisors plugin gathers these under "For the advisor" in its /alts-brief skill.